**Q: I put `CLAUDE_CODE_PROJECT_DIR_NAME` in the `env` block of my settings file with the value `team.alpha`. Why does Claude Code ignore it?**

Two things are wrong. The first is placement. Claude Code reads this variable a single time, at startup, from the shell environment that launches `claude`, so a settings file's `env` block cannot set it.

The second is the value. A valid project directory name has 1-64 characters drawn from letters, digits, hyphens, and underscores, and it can't be a Windows device name such as `con`. The dot makes `team.alpha` invalid, and with any invalid value Claude Code falls back to the name derived from the working directory path.

```bash
CLAUDE_CONFIG_DIR=/srv/tenant-a CLAUDE_CODE_PROJECT_DIR_NAME=team-alpha claude
```

`CLAUDE_CONFIG_DIR` must also be set, and you need v2.1.234 or later.